**Glossary: thinking terms for Claude Fable 5.2 and Claude Mythos 5.2 on the Claude API**

**Adaptive thinking.** The thinking mode of Claude Fable 5.2 (`claude-fable-5-2`) and Claude Mythos 5.2 (`claude-mythos-5-2`). It is always on for both models.

**Effort parameter.** The control for how deeply these two models think. Because adaptive thinking stays on, effort is what a developer adjusts to change thinking depth.

**Prefix check.** A test that the API applies to a thinking block: has anything ahead of the block changed since the model produced it? The content it covers is the `system` prompt, the `tools`, and every earlier message. On Claude Fable 5.2 and Claude Mythos 5.2, failing it produces a 400 error with the message `The block is bound to a different conversation`.

**`thinking-binding-controls-2026-08-01`.** The beta header used with the two entries below.

**`"drop_block"`.** A value for `thinking.block_binding.prefix_mismatch_behavior`. With the beta header sent, it tells the API to discard the thinking blocks that fail the prefix check and carry on instead of returning the 400 error. The relevant fragment of the request body looks like this:

```json
{
  "thinking": {
    "block_binding": {
      "prefix_mismatch_behavior": "drop_block"
    }
  }
}
```

Dropping blocks can raise output tokens, so this setting is a stopgap to use while the edit that caused the mismatch gets fixed.

**`input_transformations`.** A top-level array in the response that names each dropped thinking block. It reports blocks removed by `"drop_block"`. With the beta header, it also reports blocks removed because a conversation switched to a model that can't read them. Java and PHP spell the field `inputTransformations`, while C# and Go spell it `InputTransformations`.